A compliance gap that turns up twice should occupy one entry in a tracker, not two. Anthropic's Regulatory Counsel plugin (regulatory-legal, in the claude-for-legal GitHub repository) settles identity with two fields: if the requirement matches and the affected policy matches, the findings are one gap. The instruction applies whenever results from the policy-diff skill are added to `gap-tracker.yaml`. Appending those results without double-counting is the job given to Claude by the ingest mode, numbered Mode 1, of the gap-surfacer skill.